**Fixing "This conversation is too long for me to process" in Claude Tag**

Claude Tag's message "This conversation is too long for me to process" is resolved by starting a new Slack thread. Pasting a summary of where the previous thread left off is optional, and it gives Claude a place to continue from. The wording differs in a direct message (DM): there the message ends with "Click *New Chat* in the top right to start a fresh session" in place of the request to start a new thread.